**What Linked billing may charge to a customer**

Linked billing, a beta feature of Claude Platform OAuth apps on the Claude API, lets an app's operator send requests that a customer's Claude organization pays for. The operator bills a customer only for the Claude usage that the customer and their users cause in the operator's product. The product should tell customers what they will be billed for before real customers link.